**I figured everything administrative for Claude Platform on AWS would sit in one dashboard. I need to review our workspaces and also deal with the subscription. Same place?**

Those two tasks belong to two different tools.

| Task | Where to go |
| --- | --- |
| Look at workspaces, usage and cost | Claude Console (platform.claude.com) |
| Manage the subscription and billing | AWS Marketplace |

So review your workspaces in the Claude Console, which you sign in to by way of the AWS Console, and handle the subscription in AWS Marketplace. The split mirrors how Claude Platform on AWS is built: Anthropic operates the platform, and AWS supplies authentication, IAM-based access control and the billing integration through its Marketplace.